Prompt caching returned a modest 1.7 factor (uncached cost divided by cached cost) on Anthropic's Claude Managed Agents tasks with Claude Haiku 5.5, measured October 7, 2026. Sessions were short, with a median of 4 requests. Most input tokens entered as tool results on the second or third request, leaving only one or two chances to read them from the cache. On the token counts as recorded, the factor was 1.9, since the five attempts at each task ran side by side and read each other's cache entries.